Flaky tests, sparse telemetry, and thin coverage are common in older systems, and they can make it hard to prove that a modernized change is correct. Finding those weak spots belongs to the work of defining a "certificate," meaning the conditions each change has to pass. Where the evidence falls short of supporting a strong one, Claude can be used to create it: more tests, a replay harness, or a prod-parallel setup. Anthropic's September 23, 2026 article "How to prepare for AI-driven code modernization projects" calls this one of the most useful things to do at that step.